A single check guards `kms:DescribeKey` in the sample key policy for a customer-managed encryption key (CMEK) on Claude Platform on AWS, where `<AWS_ACCOUNT_ID>` identifies the AWS account hosting the organization:

```json
"Condition": {
  "ArnLike": {
    "aws:SourceArn": "arn:aws:aws-external-anthropic:*:<AWS_ACCOUNT_ID>:workspace/*"
  }
}
```

The statement that allows `kms:Encrypt`, `kms:Decrypt`, and `kms:GenerateDataKey` has that same `ArnLike` entry and one more, which matches the workspace's compartment ID in place of `<COMPARTMENT_UUID>`:

```json
"StringEquals": {
  "kms:EncryptionContext:anthropic:compartment_uuid": ["<COMPARTMENT_UUID>"]
}
```

That two-condition statement is `AllowClaudePlatformOnAWSCrypto`.